AI Fluency for Scientists (beta) on Claude Academy has learners build three things as they go. The first is a workspace where Claude already knows their research, so they can stop explaining it. The second is an agent that finds the new papers in their field and reports to them every week. The third is a five-task benchmark that shows whether a new model is better at their own work.